**`document_index` spans the whole Claude request**

`document_index` tells an application which supplied document a Claude API citation comes from. It is 0-indexed over the list of all document content blocks in the request, and that list spans every message. Suppose the first user message includes two manuals and a later user message adds a changelog. The manuals are 0 and 1, and the changelog is 2, because numbering carries on from earlier messages with no restart.